**Q: I have a Claude Pro account under my university address. IT says they're adding me to single sign-on for the school's Claude for Education account. That wipes out my Pro account, right?**

It doesn't. When single sign-on (SSO) is enforced on a Claude for Education account, users who are added to the university's SSO application keep access to their existing Free, Pro, or Team accounts registered with their university email. You will have both the Education account and your Pro account, and you can toggle between them. The condition is that you really are added to the SSO application. People left out of it lose access to their existing accounts if "Enforce SSO for Claude.ai" is enabled.